Tool access, autonomous decision-making, context persistence and multi-agent coordination are among the security considerations that Anthropic identifies as unique to agentic systems. Security and risk leaders planning an enterprise deployment of autonomous AI agents will find them treated in a guide that Anthropic released on May 27, 2026, called "Zero Trust for AI agents."